**I see `"enabled": {"supported": false}` in the Models API response for Claude Opus 4.8. Does that mean thinking is switched off for this model?**

No. In that response, `enabled` is the name of a thinking type, one of two listed under `types`. Here is the whole entry for Claude Opus 4.8:

```json
"thinking": {"supported": true, "types": {"enabled": {"supported": false}, "adaptive": {"supported": true}}}
```

The outer `"supported": true` says the model supports thinking. The inner flags tell you which types: `adaptive` is supported and `enabled` is not. So Claude Opus 4.8 offers adaptive thinking only, out of those two types. In the Python SDK, the adaptive flag is `m.capabilities.thinking.types.adaptive.supported`, read after confirming that `capabilities` isn't `None`.